A bicycle manufacturer saves a daily snapshot of its Claude Enterprise (claude.ai) groups and emails the differences to IT. One morning the email claims that the design group lost all its custom roles, and the next morning that it regained them. Nobody changed anything.

The snapshot code wrote `group["role_ids"] or []`, which merges two different Admin API answers. `role_ids` lists the IDs of the custom roles attached to a group. An empty list, `[]`, means the group has no roles. A `null` means role data was temporarily unavailable, so the read was degraded and reveals nothing about the group's roles.

The fix is to test for `null` and fetch the group again with `GET /v1/organizations/rbac_groups/{rbac_group_id}`:

```python
# group is the parsed JSON body of the response
needs_retry = group["role_ids"] is None
has_no_roles = group["role_ids"] == []
```